Typing a password at a prompt, instead of inside a command, keeps it out of your shell history. Self-hosted Claude Managed Agents on Kubernetes uses that approach for the SMTP password. Execute the following by itself and enter the password:

```bash
IFS= read -rs SMTP_PASSWORD
```

The next commands write it to the Secret as `CMA_MAIL__PASSWORD`, leave existing keys alone and clear the variable:

```bash
[ -n "$SMTP_PASSWORD" ] && printf '{"data":{"CMA_MAIL__PASSWORD":"%s"}}' "$(printf %s "$SMTP_PASSWORD" | base64 | tr -d '\n')" \
 | kubectl -n cma-server patch secret cma-server-keys --type merge --patch-file /dev/stdin
unset SMTP_PASSWORD
```

Look for `patched` in the output. The target is `cma-server-keys` unless `server.secretName` is set or `earlierNames: true` brings in the earlier names.